Support staff at Helen's booking platform look customers up by a database key such as `cust_48213`. She wants that key stored on each customer's record in the Claude API so the two systems can be matched, and she hopes it might also stop accidental double registration.

The place for it is `reference_id` in `external_user_details`, on the beta Create User Profile endpoint (`POST /v1/user_profiles`). It holds the platform's own reference for the entity, for example the key of the end-user's row in the platform's database, in 1 to 255 characters.

```json
{ "external_user_details": { "reference_id": "cust_48213" } }
```

Anthropic does not interpret the value and does not enforce that it is unique, so Helen can't rely on it to block duplicates. Under the legacy `user-profiles-2026-03-24` and `user-profiles-2026-08-18` beta headers, the top-level `external_id` is taken instead.